The `-days 1825` flag in the OpenSSL command for a Claude Enterprise MCP tunnel's "Your own CA" option sets how long the certificate authority (CA) is valid, which is 5 years. "Your own CA" is the option in which you create the CA yourself and give it to the stack's setup component. Replacement is your job, and it has an earlier deadline than the expiry date: replace the CA while more than 90 days of its validity remain.